**An error handler that stopped firing in a mod**

Ibrahim maintains a mod, an extension whose hooks respond to events in Claude Code. One hook makes calls that raise further events, and he had come to count on the hook's `.catch` handler being consulted for those. After an update, the logging he placed in `.catch` goes quiet, although nothing seems broken.

Claude Code 2.1.301 (October 15, 2026) changed when that handler runs. A mod hook's `.catch` handler runs only in two cases: the hook throws, or the hook times out. Events raised beneath the hook's own calls skip that hook without asking its `.catch`.

The silence therefore means his hook neither threw nor timed out. Ibrahim keeps `.catch` for handling those two failures and removes the logic that expected it to run for events raised under the hook's own calls.